A termination analysis written for one place may not hold if the employee actually works in another state or country, or if choice of law is contested, because final-pay timing, release requirements, notice obligations and employment rules generally vary materially by jurisdiction. To make that limit explicit, `/termination-review` in the employment-legal plugin of Anthropic's claude-for-legal repository includes a jurisdiction assumption. It says the review relies on the jurisdiction given in Step 1 and on defaults from the plugin config's Jurisdictional footprint.